Halfway through preparing a board memo, an analyst named Wei gets a notice in Claude that she is close to her monthly spending cap. She is a member of a Claude Enterprise organization and has no idea who controls the number. Her plan is to ask around in the office chat until someone knows.

Claude Enterprise has a built-in route for this, called spend limit increase requests. Members are notified as they approach their spend limit, which is the notice Wei saw. Once she actually reaches the limit, she can request more. The request goes to her organization's admin, meaning an Owner or Primary Owner, the roles that can change spend controls.

The two stages differ: nearing the limit brings a notification, and reaching it opens the option to ask. On the admin side, the Spend Limits API also covers these requests.